**I'm reading SEP-1686 and assumed a server without task support would reject a request carrying task metadata. Wouldn't my call just fail?**

It wouldn't, under that design. SEP-1686, the Model Context Protocol (MCP) tasks proposal created 2025-10-20, describes "task-augmented" requests: ordinary requests with task metadata added so the result can be fetched later. When the server had no task support for that type of request, it was meant to disregard the metadata, do the work as usual, and send the result back in the response to the original request. Your call would behave like a normal one.

Keep in mind that SEP-1686 is a historical record of an experimental feature, and the current MCP specification holds the authoritative requirements.